**Q: My Windows app joins Zoom meetings through the Meeting SDK without any user token. I heard the rules tighten in 2026. What are the dates?**

There are two, according to the Windows Meeting SDK troubleshooting guide in the partner-built Zoom plugin (anthropics/knowledge-work-plugins), written for Zoom Windows Meeting SDK v6.7.2.26830. They concern OBF and ZAK tokens, the two token types the guide names for joining a meeting non-anonymously.

- **February 7, 2026:** from this date, OBF tokens must be valid, meaning well-formed and not expired.
- **March 2, 2026:** from this date, anonymous joins are no longer allowed, and the app must provide a valid OBF or ZAK token.

The March date is the one that affects your app, since joining with no token is an anonymous join.